**Q: How does my MCP authorization server know that a callback address really belongs to the client and wasn't slipped in by an attacker?**

Client ID Metadata Documents provide redirect URI attestation. In this scheme the client's ID is an HTTPS URL pointing to a JSON file that lists its `redirect_uris`. According to SEP-991, a Model Context Protocol (MCP) proposal created 2025-07-07, the document cryptographically binds those redirect URIs to the client identity via HTTPS. Servers can therefore trust that they are client-controlled rather than attacker-supplied, which prevents the redirect URI manipulation attacks common with self-asserted registration.

One exception matters: by themselves, these documents cannot prevent localhost URL impersonation. SEP-991 is Final and preserved as a historical record; authoritative requirements are in the current MCP specification.